**Why would my connector sign-up test get blocked, or install the connector for all my colleagues?**

A teammate warned me about this and I thought he was exaggerating.

**Answer:** He wasn't. Both outcomes are possible when the Claude account running the test is on a Team or Enterprise plan: the test might be blocked, or it might add the connector for the whole organization.

For testing sign-up from your connector (the beta **Continue with Claude** dialog box shown when people add a connector), pick an account on a Free, Pro, Max or Ultra plan if you can. Whichever account you choose must be able to add connectors.